**Where do Agent Skills physically live, and how does Claude get at them? Is there some dedicated protocol?**

Claude works with Skills through ordinary bash commands, the same ones you would use to move around files on your own computer. Skills run in a code execution environment that gives Claude filesystem access, bash and the ability to execute code. Each Skill exists there as a directory on a virtual machine, for instance:

```text
skills/pdf/
  SKILL.md
  forms.md
  reference.md
  extract_fields.py
```

Claude reads the Markdown files and runs the script through bash. On the Messages API, that environment is the code execution tool's container, so a request using Skills includes that tool.